**"Drafted" compared with "Handled" in the inbox-manager skill**

The inbox-manager skill in Anthropic's Small Business plugin sorts email into three buckets. "Needs you" is for items the owner personally has to act on. The other two buckets differ as follows.

| | Drafted | Handled |
|---|---|---|
| Typical mail | Routine customer questions, scheduling back-and-forth, supplier confirmations, asks answered a dozen times before | Receipts, newsletters, shipping notices, already-accepted calendar invites, platform notifications, automated reports |
| What Claude is told to produce | A written reply that waits for a yes | One line giving a count with categories, never a list |
| What the owner does | Skims and approves, without having to think | Can ask to see any category |

Most mail, the triage rules say, ends up in "Drafted."

Several edge cases mark the limits of "Handled." Cold sales pitches belong there: Claude is told not to draft a reply to them and not to surface them, since owners get dozens and every pitch surfaced costs credibility. A newsletter also stays in "Handled" when its sender is a real person whom the owner knows, because knowing the sender does not make the message actionable.

Receipts are normally "Handled," but a thread containing both a receipt and a question is treated differently. In that case the question wins, because the rules bucket mail by what the owner has to do and not by what the email mostly is.